**Briefing: the "Tool, skill, or subagent?" workshop at Code w/ Claude 2026 Tokyo**

Karan Sampath of Anthropic was the listed speaker for a workshop titled "Tool, skill, or subagent? Decomposing an agent that outgrew its prompt" at Code w/ Claude 2026 Tokyo. The agenda gave it a 45-minute afternoon slot, from 14:00 to 14:45 Japan Standard Time (JST).

The workshop's description opened with a single question: "When does logic belong in a tool, a skill, or a subagent?" Tools, skills and subagents are the three candidate homes for an agent's logic that the title names, and the session was built around a decision framework for choosing among them.

Participants were meant to learn that framework by doing the work themselves. The plan had three parts. First, they were to inherit an existing inventory agent that was 402 lines long. Second, they were to decompose it, meaning break it into parts, live on Claude Managed Agents. Third, they were to run evals (evaluations of the agent) after every change in order to see what flipped.

For people who want to catch up on the conference, material was recorded at Code w/ Claude 2026 Tokyo and is ready to replay. The recordings are described as covering keynotes, demos, and conversations with the teams behind Claude.